`diagnostics`, a subagent in the support-desk example of anthropics/single-agent-loop-kit, has the planted verdict `as-tool`, meaning it should be called as a tool. On every call it downloads a 900-line device log of about 50 KB. The example's synthetic traces show about 30,000 input tokens per call for it, against 1,000 to 3,000 for the other subagents, and nothing else needs the log afterwards. The answer key adds that the job fits one bounded call: "serial number in, fault and fix out."